A research assistant built on Claude Mythos 5.1 in Microsoft Foundry may need to condense a long session at a point its own code chooses. The Azure-hosted offering does not list that model for the job, nor any other Mythos or Fable model. Support for Claude Mythos 5.2, 5.1 and 5, and for Claude Fable 5.2, 5.1 and 5, is listed only on Microsoft Foundry (hosted on Anthropic). The capability involved is the Messages API beta called on-demand compaction, with header `compact-2026-09-04`.